Ticket volume has climbed for a quarter, and the head of customer support at a software company cannot tell why from the totals alone. He enters this in Anthropic's Data Analyst plugin:

```
/analyze What's causing the increase in support ticket volume over the past 3 months? Break down by category and priority.
```

After the data is gathered, the analysis step of the `/analyze` skill gives Claude four instructions. It is to calculate relevant metrics, aggregations and comparisons. It is to identify patterns, trends, outliers and anomalies. It is to compare across dimensions such as time periods, segments and categories, which in his case means months, ticket categories and priorities. For complex analyses, it is to break the problem into sub-questions and address each one. The results then pass through the skill's validation checks before they are presented to him.